Wei's tracing backend struggles with very large records, so he wrote a filter that trims long prompts after they arrive. The Claude API can do the trimming before delivery.

On a telemetry destination (a registered OpenTelemetry endpoint), `traces.max_content_bytes` caps the bytes of content in one exported span. Content means model prompts and responses plus tool inputs and outputs, and anything longer is shortened to that size. With `null`, only the API's own maximum applies.

The cap takes effect once `traces.content_mode` is `content`. A destination in `metadata_only` mode, whose spans carry no such text, keeps the value until then. Organizations with a data-handling restriction, such as under HIPAA, can't choose `content`. Wei's body for `POST /v1/organizations/telemetry_destinations`:

```json
{
  "endpoint_url": "https://gateway.example.com",
  "workspaces": { "type": "all" },
  "traces": {
    "content_mode": "content",
    "max_content_bytes": 8192
  }
}
```